Billing for a streaming refusal that comes partway through a Claude API stream covers two things: the input, and the output generated up to the stop. A streaming refusal is what happens when a safety classifier halts a response as it streams. The rule applies to a stream stopped in the middle, and a refusal that comes before any output is a separate case under refusals and fallback pricing.